The Roboflow plugin for Claude connects an AI agent to Roboflow for computer vision work, and its marketplace listing includes twelve device tools:

- `devices_create`
- `devices_get`
- `devices_list`
- `devices_get_config`
- `devices_get_config_history`
- `devices_get_default_config`
- `devices_update_config`
- `devices_get_events`
- `devices_get_logs`
- `devices_get_telemetry`
- `devices_streams_get`
- `devices_streams_list`

Every one of these names starts with the prefix `devices_`, in the plural form.